Mei is writing a typed client library for her team at a travel agency. She notices two similar type names for things she sends to an agent session and cannot tell which describes the outgoing data and which describes what comes back.

In the beta Managed Agents API on Amazon Bedrock, `BetaManagedAgentsBedrockEventParams` is the union type for event parameters that can be sent to a session. `BetaManagedAgentsBedrockInputEvent` is the union type for those sendable events as the server returns them. Each union has six variants, among them user message, user interrupt and user tool confirmation.

The variant names follow the same split. On the sending side Mei finds `BetaManagedAgentsBedrockUserMessageEventParams`, `BetaManagedAgentsUserInterruptEventParams` and `BetaManagedAgentsUserToolConfirmationEventParams`. On the returned side she finds `BetaManagedAgentsBedrockUserMessageEvent`, `BetaManagedAgentsBedrockUserInterruptEvent` and `BetaManagedAgentsBedrockUserToolConfirmationEvent`. She uses the first group to build requests and the second to parse the server's versions.